Three months after launching a recipe-sharing app, Tomás has twenty feature ideas, almost no usage data and one afternoon to rank them.

The ICE score fits his position. The roadmap-update skill in Anthropic's Product Management plugin presents ICE as simpler than RICE, the framework that scores Reach, Impact, Confidence and Effort. It recommends ICE for quick prioritization of a feature backlog, for early-stage products, or when there is not enough data for RICE.

Tomás scores each idea from 1 to 10 on three dimensions. Impact is how much the idea will move the target metric. Confidence is how sure he is of that impact estimate. Ease is how easy the idea is to implement; it is the inverse of effort, so a higher number means easier. He then multiplies the three:

```
ICE Score = Impact x Confidence x Ease
```